**Our proxy seems to strip `retry-after` from Compliance API 429s. How long should the client wait?**

Without the header, use exponential backoff: start at 1 second and double up to 60 seconds. When `retry-after` is present, wait that many seconds. It might include a small safety margin beyond the window reset time in `anthropic-ratelimit-requests-reset`, so honor `retry-after`.

```python
def wait_seconds(headers, attempt):
    value = headers.get("retry-after")
    if value is not None:
        return int(value)
    return min(2 ** attempt, 60)
```

In this Python helper, `attempt` starts at 0. One special case needs extra handling: a 429 from the remote session endpoints' second request budget always sends `retry-after` as `1`, a minimum wait, so back off exponentially if it repeats.